**Fields to expect when parsing a memory version**

A parser for one entry of a memory's history in the Claude API (beta) meets several groups of fields. Identifiers are `id`, `memory_id`, and `memory_store_id`. The kind of record is given by `type` (`"memory_version"`) and `operation` (for example `"created"`). Content-related fields are `content`, `content_sha256`, `content_size_bytes`, and `path`. Creation is covered by `created_at` and `created_by`, redaction by `redacted_at` and `redacted_by`. All of them appear in the example 200 response of Retrieve a Memory Version.